`organization_role` is a property of a Claude Platform service account, with the value `developer` or `admin`. In Workload Identity Federation, the role of a rule's target service account determines which OAuth scopes the rule can grant. A rule that grants `org:admin`, the scope for the Admin API, must target a service account with `organization_role=admin`.